**The account email check in Claude Code**

The account email check is a Claude Code safeguard that refuses the use of your email address as a client's identity. Version 2.1.325, dated November 13, 2026, widened its reach. The check began to apply in four more places: scripts that a command runs, file writes, web fetches, and calls to MCP (Model Context Protocol) servers.